Delegation, Description, Discernment, and Diligence are four competencies whose names all begin with the letter D. Learners meet them in Claude 101, a Claude Academy course on working effectively with Anthropic's AI assistant Claude, as part of learning how to get better results. The name for the four competencies taken together is AI Fluency.